# The four `skillOverrides` values

`skillOverrides` in Claude Code settings maps skill names (the keys) to one of four visibility states (the values):

| Value | Listed to Claude | In `/` menu |
| :- | :- | :- |
| `"on"` | Name and description | Yes |
| `"name-only"` | Name only | Yes |
| `"user-invocable-only"` | Hidden | Yes |
| `"off"` | Hidden | Hidden |

Any skill that has no entry in `skillOverrides` is treated as `"on"`.